**Why client-side trimming should be rare and large**

Each time application code cuts older turns from a Claude API conversation, the thinking in the remaining turns becomes invalid on models with preserved thinking, such as Claude Sonnet 5.6. The same happens when the application substitutes a summary it wrote. A few big cuts therefore cost less reasoning than many small ones. Stale tool results have their own mechanism, context editing. For a cut or summary made by your own code, handle the invalid thinking by stripping it from the kept turns or by sending `"drop_block"`.